**Q: What's `inline_agents` for in a Claude Managed Agents `multiagent` block? I never set it and wonder what I'm getting.**

You're getting it switched on, because that's the default. `subagents.inline_agents` lets the coordinator delegate to agents that it defines itself, in addition to the stored agents that you listed in `subagents.predefined_agents`. These self-defined agents run on the coordinator's model and have all of its tools. If your coordinator uses `claude-opus-5-6` with a broad tool set, an inline agent is on `claude-opus-5-6` with that same tool set, whatever cheaper or narrower workers the roster lists.

The setting belongs to the beta `multiagent_20261001` type. To restrict delegation to the listed agents, set `"inline_agents": {"type": "disabled"}` under `subagents`, and do the same under `workflows` when dynamic workflows are on.